**Self-test with answers: rules and verification for Idira SWA on Claude Platform**

Background: Idira Secure Workload Access (SWA) issues a workload a JWT-SVID, a short-lived token holding its SPIFFE ID. Workload Identity Federation exchanges it for an Anthropic access token when a federation rule matches. The JWT-SVID reaches the Anthropic SDK either from a file written by spiffe-helper or from a token provider, a function that fetches it from the SWA Agent.

**1. A workload's SPIFFE ID is identical on every deployment. Should `subject_prefix` contain `*`?**
No. The wildcard is for IDs in which some part changes. A stable ID is matched in full, which keeps the rule narrow.

**2. A reporting service joins the cluster and needs Claude API access unlike that of the existing chatbot. What gets created?**
Two things: a federation rule and an Anthropic service account. The guideline is one rule for each service account.

**3. A team replaces spiffe-helper with a token provider and leaves the rule untouched. What might break?**
The match. In the file setup, SWA identifies spiffe-helper itself. With a provider, the rule has to match the workload's own SPIFFE ID, and the two IDs can differ, so `subject_prefix` may need an update.

**4. In a spiffe-helper setup, a test call run where the workload runs gets a reply from Claude. Is the setup confirmed?**
Not yet. The **Authentication events** tab in the Claude Console (`platform.claude.com/keys/workload-identity?tab=history`) must also show a successful exchange. A reply with no exchange means the SDK used another credential.